The Canva connector for Claude, according to its listing in the Claude marketplace, lets users browse, summarize, autofill and generate new Canva designs directly from Claude. The listing invites users to make Canva a native part of their AI workflow and calls it "an AI-powered design agent that helps you create polished visuals faster, with less friction." That description is the listing's own claim about the connector.